**Heavy customer-paid traffic doesn't use up your tier's cap**

However much Claude API usage you bill to linked customers in a month, it brings your organization no closer to its usage tier's monthly spend cap. The exemption covers counting only. If your organization does arrive at the cap, every request that it sends is refused, and requests marked for a customer under Linked billing (the Claude Platform OAuth beta for customer-paid usage) are no exception. The refusal is identified as `enforced_spend_limit_reached`.